**Python SDK. Does `effort` go in the `thinking` dict where the budget was?**

No, it has its own parameter, `output_config`. In a Messages API call with adaptive thinking, the `thinking` dict carries the type and no budget. The old extended thinking argument was `thinking={"type": "enabled", "budget_tokens": 10000}`. Here is the replacement on Claude Sonnet 4.6:

```python
client = anthropic.Anthropic()

prompt = "A $120 jacket is 25% off. What is the sale price?"

response = client.messages.create(
    model="claude-sonnet-4-6",
    max_tokens=16000,
    thinking={"type": "adaptive"},
    output_config={"effort": "high"},
    messages=[{"role": "user", "content": prompt}],
)
```

`budget_tokens` is removed entirely, and `output_config.effort` takes over the job of setting thinking depth. The `"high"` above is only an example. Begin with the level recommended for your model and settle the value by comparing levels on your own evaluations.